A florist on a Max plan spends her evenings placing small orders for ribbon and wrapping paper. She wants an assistant that finds the supplies and pays for them once she agrees, so she no longer works through every checkout herself.

Connecting Link to Claude Duet does this. Link is Stripe's digital wallet, and once it is connected, Claude Duet can pay for purchases that she approves. She selects her avatar in Claude Duet, selects the option to connect payments, chooses Link, signs in to her Link account and approves access. For each order, Claude Duet asks her first and cannot pay until she approves the amount in the Link app.

Claude Duet is a research preview for Pro and Max plans in the US, and Link requires a US payment method. Some sites can block Claude Duet from paying, so she may occasionally need to finish an order herself.